**Okay, newbie moment: I gave my Claude Managed Agents agent a custom tool for looking up inventory, and I expected Anthropic to call it. What am I supposed to do instead?**

Custom tools are the type that your own application runs, and the exchange happens through events in three steps. First, the agent emits an `agent.custom_tool_use` event when it wants the inventory lookup. Second, your application reads the `evaluated_permission` on that event to learn whether the call is allowed. Third, if it is allowed, your code performs the lookup and sends the outcome back as a `user.custom_tool_result` event. Keep the second step ahead of the third: receiving the event is not by itself a signal to execute, so run the tool only for an allowed call.